**How do I make the Python SDK retry on Opus when Fable 5 refuses, without adding beta headers everywhere?**

*I'm calling Claude Fable 5 from Python and want client-side fallback, but I'd rather not touch every request.*

Install the Anthropic Python SDK's refusal-fallback middleware once, when you create the client:

```python
from anthropic import Anthropic, BetaRefusalFallbackMiddleware

client = Anthropic(
    middleware=[BetaRefusalFallbackMiddleware([{"model": "claude-opus-4-8"}])],
)
```

The list you pass is the fallback chain, meaning the models tried in order after a `stop_reason: "refusal"` turn. Here it holds just Opus 4.8. Individual requests need no `betas` argument; call `client.beta.messages` as usual. The middleware is mutually exclusive with the server-side `fallbacks` parameter, so use one or the other, and keep a separate client without the middleware for any server-side `fallbacks` request.